`runner.params` is the basis for retrying after unparseable tool-input JSON rejects a streaming loop over the Claude TypeScript SDK's beta tool runner. Catch the error, rethrow API errors, and otherwise build a new runner from those params, with a cap on consecutive failures. An `is_error` tool result is no alternative: the `tool_use` block never completed, so no `tool_use_id` exists to answer.

```typescript
for (let attempt = 0; ; attempt++) {
  try {
    for await (const messageStream of runner) {
      await messageStream.finalMessage(); // check stop_reason here
      attempt = 0;
    }
    break;
  } catch (err) {
    if (err instanceof Anthropic.APIError || attempt >= 2) throw err;
    runner = client.beta.messages.toolRunner({ ...runner.params });
  }
}
```